**Reference: the 15 tools in the Prefect plugin for Claude**

Prefect's plugin in the Claude marketplace, which has the tagline "Inspect Prefect workflows," links Claude to Prefect Cloud for workflow inspection. Its listing names 15 tools, and the hosted tools are read-only. Sorting the tools by how their names begin splits them into three groups of two, ten and three.

*Names beginning with `docs_` (two tools).* These are the plugin's documentation tools, used for searching current Prefect documentation and release notes.

```
docs_get_release_notes
docs_search_prefect
```

*Names beginning with `get_` (ten tools).* This is the largest group, making up two thirds of the list.

```
get_automations
get_dashboard
get_deployments
get_flow_run_logs
get_flow_runs
get_flows
get_identity
get_object_schema
get_task_runs
get_work_pools
```

*The remaining names (three tools).* None of these shares a prefix with another tool in the plugin.

```
list_authorized_workspaces
orientation
read_events
```

Several names in the `get_` group are easy to confuse. Three of them begin with `get_flow`: `get_flows`, `get_flow_runs` and `get_flow_run_logs` are separate tools. `get_task_runs` is a further tool, distinct from `get_flow_runs`.

The wording of the names matches the plugin's read-only status. The verbs that appear in them are get, search, list and read, and no tool name contains a verb such as create, update or delete. The tool `orientation` is the only one whose name is a single word.